**Our enterprise customer negotiated lower rates with Anthropic. Surely their spend cap for our app is measured at those rates?**

No, it's measured at list prices. A Linked billing spend cap (Linked billing is in beta on Claude Platform) adds up token costs and web search fees before any negotiated discount. The amount counted toward the cap and the amount on the customer's bill can therefore differ.

For a customer with a discount, the cap's count runs ahead of the bill. With a $200 cap, they can be refused once list-price usage reaches $200, while their bill for that usage is still below $200. If that's too early for them, an Admin or Billing member can raise the cap.